**A code reviewer says my desktop approval logic "fails open." What does that mean, and how do I flip it?**

It means that a tool you didn't list gets approved. With the computer toolset (beta, Python and TypeScript Claude SDKs), a `confirm` built on an ask-first list lets every other tool through, including any that you implement later.

To fail closed, approve only the four tools with no effect on the desktop, and ask about all the others:

```python
from anthropic.tools.computer import BetaComputerConfirmContext

NO_EFFECT = {"screenshot", "zoom", "cursor_position", "wait"}

def confirm(context: BetaComputerConfirmContext) -> bool:
    if context.member in NO_EFFECT:
        return True
    return ask_user(f'Allow the "{context.member}" tool?')
```

`context.member` is the tool's name, and `ask_user()` is your own function for asking a person. A newly added tool now prompts by default.